Someone who works at a life sciences bench and has never used an AI tool does not need to prepare before learning to work with one. Neither does a computational or clinical researcher in the same field. Claude Academy has a course aimed at these working scientists that asks for no AI experience: AI Fluency for Scientists (beta).